A community cookbook app asks Claude to turn hundreds of submitted recipes into one formatted book. One long run came back shorter than expected, ending cleanly after the soups, and the app published it as though it were finished.

The app's requests to the Claude Messages API enable Resumable Messages, a beta feature in which one turn can span several requests. The short response carried `stop_reason: "server_timeout"`, meaning that the API ended the request at or before its server timeout. The ending looked tidy because `content` holds only the complete blocks in that case, but the response is truncated and should be treated that way.

Before publishing, the app should read `stop_details.resumption`. When that object's `type` is `available`, it contains a token, and the app resumes the turn with it. Any other `type` is the troubleshooting case of a response that has no token.